**I'm a freelancer, and before I hand a Canva design to a client I want a record of where every asset came from. Does the Automations.app plugin for Claude help with that?**

It has a skill for that purpose. In the Canva Design Skills - Automations.app plugin, canva-asset-rights-check tracks provenance, meaning the origin of each asset, before a client or commercial handoff. According to the Claude marketplace listing, it covers two kinds of material: assets from Canva and assets that were supplied. The listing's exact wording is "Track Canva and supplied asset provenance before client or commercial handoff." The timing is part of the description: the skill is meant for the stage before the work is handed over.